# Migration log: rewriting a Python tool error check in TypeScript

A reporting agent built on the beta tool runner, the SDK helper that executes tools and loops until Claude finishes, is moving from the Python SDK to the TypeScript SDK. The agent aborts when a tool fails rather than letting the runner forward the error to Claude.

**Before (Python).** `runner.generate_tool_call_response()` gave back a dict, `{"role": "user", "content": [...]}`:

```python
for message in runner:
    tool_response = None
    if message.stop_reason == "tool_use":
        tool_response = runner.generate_tool_call_response()
    if tool_response is not None:
        for block in tool_response["content"]:
            if block.get("is_error"):
                raise RuntimeError(f"Tool failed: {json.dumps(block['content'])}")
```

**After (TypeScript).**

```typescript
for await (const message of runner) {
  const toolResultMessage =
    message.stop_reason === "tool_use" ? await runner.generateToolResponse() : null;

  if (toolResultMessage && typeof toolResultMessage.content !== "string") {
    for (const block of toolResultMessage.content) {
      if (block.type === "tool_result" && block.is_error) {
        throw new Error(`Tool failed: ${JSON.stringify(block.content)}`);
      }
    }
  }
}
```

**What changed**

1. The method is named `generateToolResponse()` and is awaited.
2. The guard has two parts: the message must exist, and its `content` must not be a string, before the blocks are iterated.
3. A failure is a block whose `type` is `tool_result` and whose `is_error` is set.

**What stayed the same.** Both versions fetch results on `tool_use` turns, before the runner sends them. Either version could log the error and continue instead, which would let Claude handle it.

**What was lost.** The Python SDK logged every unhandled tool exception with its stack trace through the standard `logging` module. TypeScript, like every SDK other than Python, doesn't log a failed tool. Each ported tool function now catches the exception and logs it before rethrowing.